**Two admin key types, one per organization type**

Console Admin API keys and Enterprise Admin API keys both authenticate requests to the Admin API, each for its own kind of organization. A Claude Console organization can use a Console Admin API key, which starts with `sk-ant-admin...` and is provisioned by a member with the `admin` role. A Claude Enterprise organization uses an Enterprise Admin API key in its place, created in claude.ai.